Dev, a front-end engineer, built an MCP tool that shows a small interactive widget. He runs his testing UI in a container with a single published port and wants to see the widget rendered there.

Tools that carry a UI widget are MCP Apps, and the MCP Inspector shows them in its **Apps** tab. The app's UI is served from a separate sandbox port, so in Docker that port, `6275`, has to be published alongside `6274`:

```bash
docker run --rm -p 127.0.0.1:6274:6274 -p 127.0.0.1:6275:6275 \
  ghcr.io/modelcontextprotocol/inspector
```

If Dev's app declares `_meta.ui.domain`, he also publishes `6278`, as `-p 127.0.0.1:6278:6278`. Each port uses the same number inside and outside the container, because the browser is handed the in-container port. The `127.0.0.1:` prefix stays on all of them.